Each value a Kubernetes pod needs for Claude Workload Identity Federation (WIF) has its own environment variable. The federation rule's `fdrl_...` ID goes in `ANTHROPIC_FEDERATION_RULE_ID`, the organization's UUID in `ANTHROPIC_ORGANIZATION_ID`, and the Anthropic service account's `svac_...` ID in `ANTHROPIC_SERVICE_ACCOUNT_ID`. A path to the projected token, such as `/var/run/secrets/anthropic.com/token`, belongs in `ANTHROPIC_IDENTITY_TOKEN_FILE`. If the rule spans more than one workspace, the pod must also provide a `wrkspc_...` ID through `ANTHROPIC_WORKSPACE_ID`.